Cooks using a restaurant's menu-costing agent walk away mid-conversation to plate orders. The developer notices the process handling their session quits after a quiet minute and wants it to wait ten.

The setting is `--max-idle` on the `ant` CLI worker for self-hosted Claude Managed Agents (beta, header `managed-agents-2026-04-01`). It defaults to `60s`, and `0` turns the timeout off. When a session stays idle that long, `ant beta:worker run` exits and `ant beta:worker poll` moves on to the next work item in the queue. Idle time with a `requires_action` stop reason does not count toward the limit.

Placement matters here, because the restaurant's poller launches each job through an `--on-work` script. A poller with such a script ignores `--max-idle`, so the flag goes on the command that the script starts:

```bash
ant beta:worker run --max-idle 600s
```

A session that reaches the idle limit stays open, and a new event gets it claimed again.